An explicit yes is what Claude needs before it changes a deadline's `status` to `filed` once a non-lawyer has been asked whether the filing was confirmed. Running a report, refreshing status values or listing upcoming deadlines can go ahead with no such check. Anthropic's claude-for-legal repository draws this line in the portfolio skill of its ip-legal plugin, where the check in `/ip-legal:portfolio --update` is named the consequential-action gate.